**Where agent secrets are stored in Claude Managed Agents**

An agent may need a token for an MCP (Model Context Protocol) server, or a secret for a service that authenticates through an environment variable. Claude Managed Agents covers both needs with one store whose contents Anthropic manages for the developer. Server tokens go in as `mcp_oauth` or `static_bearer` credentials, which form the MCP category. Variable-based secrets go in as `environment_variable` credentials, the other category. The store that holds both is called a vault.